**Q: When should something become a skill, and how do we stop the library from getting out of hand?**

Anthropic's October 2026 guidance says skills fit when an agent needs to know how a team does its work: the steps, rules, and judgment calls that a specialist subagent's prompt used to hold. To prevent skill sprawl, it suggests that DRIs (directly responsible individuals) on each team own their skills and make sure they are well crafted, distinct, and shipped with appropriate evals. Two commands help. `/skill-creator` authors new skills that start well-formed and audits existing ones to trim, deduplicate, and restructure them. `/skill-doctor` shows what each skill in the library costs and how often it is actually used, so dead weight can be deleted.